The `ids` argument of the `anthropic_workspaces` data source, part of the Anthropic Terraform provider, is an optional List of String that limits the results to Workspaces with those IDs. It takes at most 100 IDs. The `include_archived` and `include_default` arguments still apply when `ids` is set, and IDs of Workspaces that the caller can't list are left out of the results. An empty list matches nothing, so this block returns no Workspaces:

```hcl
data "anthropic_workspaces" "example" {
  ids = []
}
```